Writing a first request to Claude Haiku 5.5 raises the question of which optional fields to fill in, and for three familiar ones the answer is to send nothing. A developer starting from a template built for another model should delete those fields from the request before pointing it at `claude-haiku-5-5`. The three parameters to omit are `temperature`, `top_p`, and `top_k`.